**`/srv/files` in `compose.config.yaml`**

`/srv/files` is the path given to the `directory` backend when you turn on the preview Files API for self-hosted Claude Managed Agents on Docker Compose. With this setting, files are kept in the stack's `files` volume:

```yaml
files:
  store: {backend: directory, directory: {path: /srv/files}}
```

Check beforehand that the host has 1 GiB of memory free. Be careful with `docker compose down -v`, which removes the `files` volume along with every file inside it.